Too many video streams can be behind performance problems when the Zoom Video SDK runs on the web, and reducing the number of participants or the resolution is the suggested fix. An incompatible browser can be behind WebRTC issues, so browser support should be checked. These two possible causes and their solutions are listed under "Web-Specific Issues" in the Video SDK troubleshooting reference of the Zoom plugin for Claude.